**Choosing an MCP authorization approach**

Whether a human should explicitly authorize access decides which Model Context Protocol (MCP) authorization approach fits. If such a user exists, the standard MCP authorization flow is the right choice. Other integrations have no such person: a CI/CD pipeline invoking MCP servers during build, test or deployment, a background service calling MCP tools on a schedule or after an event, two backend systems connected with no end user, or a daemon or long-running worker needing persistent access to MCP resources. These cases call for the OAuth Client Credentials extension.